Rafael keeps finding shell processes that Claude Code started in the background during his data-cleaning work. A line in `CLAUDE.md` asking for foreground commands shapes what Claude tries to do, but it enforces nothing.

A parameter rule does enforce it. Written as `Tool(param:value)`, a deny rule blocks a tool call based on one input parameter, and an ask rule shows a permission prompt for it.

```json
{
  "permissions": {
    "deny": ["Bash(run_in_background:true)"]
  }
}
```

The same form gives `Agent(model:opus)` for Agent calls that request the Opus model tier and `Agent(isolation:worktree)` for Agent calls that request a git worktree. This matching is for deny and ask rules only. Allowing one parameter value wouldn't establish that a call is safe overall, so allow rules continue to use each tool's specifier syntax.